**Q: I remember always having to stub `ui.render` when my Claude Code mod's drawing hook just passes the event along. Is that still required?**

A: That depends on your version. Before Claude Code v2.1.321, mounting your mod's UI in a test run with `claude plugin test` fails with `no implementation for ui.render` unless you register a `ui.render` stub, meaning a hook that answers in Claude Code's place. From v2.1.321 on, when your `ui.render` hook returns `next(e)`, for example to draw nothing while Claude is idle, the mount succeeds with no stub. A `ui.render` stub still has a use on those versions: registering one lets you choose which element `next(e)` returns.